**New to this: I installed only the Anthropic gem for Ruby, and my coworker installed only `anthropic-ai/sdk` for PHP. Is that enough for Claude Models on Google Cloud (Anthropic managed)?**

Each of you needs one more package. Claude Models on Google Cloud (Anthropic managed) authenticates with Google credentials, and in these two languages a Google auth library is installed next to the Anthropic SDK.

For Ruby, run `gem install anthropic googleauth`:

```ruby
client = Anthropic::GoogleCloudClient.new
```

For PHP, run `composer require anthropic-ai/sdk google/auth`:

```php
use Anthropic\GoogleCloud\Client;

$client = new Client();
```

The auth library's name differs by language: `googleauth` in Ruby and `google/auth` in PHP. Both clients are in beta, and the latest SDK release is the one to use.